A distributor's counsel is writing to a longtime customer who is behind on payment. Sales wants to keep the account, and finance wants a firmer warning.

In the litigation-legal plugin of Anthropic's claude-for-legal repository, the `/demand-draft` skill matches consequence language to the tone posture, the stance confirmed for the matter:

- `relationship-preserving`: "We hope to resolve this without further action."
- `measured`: "If not cured within [N] days, we will consider our options, including litigation."
- `scorched-earth`: "Failure to cure within [N] days will result in immediate legal action, including [specific relief]."

Where tone could shift, the draft also carries a compact alternative in brackets, in this format:

> *The attached invoice of $X remains unpaid.* [or more assertive: *You have failed to pay the attached invoice of $X, due [date].*]

Counsel can see both wordings in the draft and choose between them during review.